Before Claude Code Action runs with `use_bedrock: "true"`, its example workflow for AWS Bedrock sets up AWS credentials through OIDC (OpenID Connect). Two values are supplied: the role to assume, read from `${{ secrets.AWS_ROLE_TO_ASSUME }}`, and the region, which the example gives as `us-west-2`. The step is named "Configure AWS Credentials (OIDC)" and the action it calls is `aws-actions/configure-aws-credentials@v4`.

```yaml
- name: Configure AWS Credentials (OIDC)
  uses: aws-actions/configure-aws-credentials@v4
  with:
    role-to-assume: ${{ secrets.AWS_ROLE_TO_ASSUME }}
    aws-region: us-west-2
```